The `portfolio-rebalance-review` skill in Anthropic's Claude for Financial Advisors plugin warns that a portfolio platform's benchmark fields can return a plausible return for an asset-class index rather than the household's assigned benchmark. Claude is told to present a benchmark return as the household's only when the data it came from ties it to that household or account. A performance report that states the household's benchmark makes that tie, and a bare benchmark field returned for a position or an index does not. Otherwise Claude names what the return is measured against or marks the comparison "— pending assigned benchmark".